**What the judge rejected in the Claude Cookbook RAG guide**

Claude 3.5 Sonnet, the judge in the recorded end-to-end evaluation of the Claude Cookbook guide "Retrieval augmented generation" (July 2, 2024), compared each Generated Answer from the RAG system with a reference Correct Answer. It returned `<is_correct>false</is_correct>` in two kinds of cases. The first was omission of a key element, such as naming only one of two required items. The second was substitution, where the Generated Answer gave substantively different information from the reference rather than a minor wording variation.